Handing the cloud-side setup to a colleague is supported when you link an account in Anthropic's Verification Portal: you send the setup commands to the cloud admin. An Azure handoff also includes the directory (tenant) ID and is split in two, with a holder of a Microsoft Entra role such as Cloud Application Administrator running the first command and a subscription owner running the second. To see the commands for an AWS account, click **Or use the AWS CLI**.